A variant curator, whose job is to judge which DNA changes explain a patient's condition, hears that AI is coming to her lab and worries about her role. Professor Daniel MacArthur of the Centre for Population Genomics described a different aim. He said tools like Claude can take complex types of information and weave them together in ways human experts can instantly use, with easy approaches to validate against the evidence. The goal, in his words, "isn't to replace expert human labor, but to allow clinical curators to make more sense of more data at the right time." MacArthur said his team thinks AI tools empowering human expertise is the only way to make rare disease diagnosis work at scale.